How long should a program pause before asking again? The author of a Rust tool that captions old photo albums with Claude is about to hard-code a five-second sleep after every "too many requests" reply, and suspects that five is a guess.

No such sleep is needed for the retries that the Anthropic Rust SDK (beta) makes itself. Between attempts, it waits for the time given in the response's `retry-after` header. Without that header, it uses a short exponential backoff, meaning a brief delay that grows from one attempt to the next.

This waiting happens inside an ordinary call, which by default is retried up to two times for errors such as 429 Too Many Requests. The number of retries can be raised for one request:

```rust
let message = client.messages().create(params).max_retries(5).await?;
```